Will the token rate change after an upgrade? For an application on Claude Sonnet 5.5 it stays put, and an application on Claude Sonnet 5 likewise keeps its input and output prices. An application on Claude Haiku 5.5 or Claude Haiku 4.5 pays a higher price for each token. These comparisons all describe a move to `claude-sonnet-5-6`, the Claude API model ID of Claude Sonnet 5.6.